The place where Claude's inference runs and the place where data is stored are both set through one feature in a Claude Console organization, the organization type for building with the Claude API. An administrator who wants to set either location, for inference or for storage, should look for that feature under the name data residency.